**We're comparing foundation models ourselves. How did Claude rank in Armanino's comparison, and how broad was it?**

AJ Yawn, Partner in Charge, Product & Innovation at Armanino LLP, said the accounting firm evaluated every foundation model available on Amazon Bedrock. He called Claude "the consistent top-performer." Two things set it apart in his view: it hallucinates a lot less, and the quality of its output is significantly better than that of any other model Armanino evaluated. He summed up the gap as "It's simply night and day." This is Yawn's judgment as quoted in Anthropic's customer case study, in which the Claude generation he names is the Claude 3 model family, and the comparison he describes covers the models offered on Bedrock.